`Compliance API is not enabled for this organization` arrives with status 400 when you request the Activity Feed on Claude Platform on AWS while the Compliance API is off. To fix it, open the Compliance page in the Claude Console (platform.claude.com/data-controls/compliance) and turn on the **Compliance API** toggle. Wait about 1 minute, then repeat the request.